**Q: I have one growth figure comparing this year with last year, and another that's supposed to be an annual rate across several years. Which formulas does the pitch-deck skill in Anthropic's Pitch Agent plugin use to check each one?**

The skill's calculation reference, `calculation-standards.md` in the anthropics/financial-services repository, gives one formula for each case. For this year against last year, it uses year-over-year (YoY) growth, with the prior year as the denominator:

```
YoY Growth = (Current Year - Prior Year) ÷ Prior Year × 100
```

For an annual rate across several years, it derives the compound annual growth rate (CAGR) from the two endpoints, where n is the number of years between them:

```
CAGR = (End Value ÷ Start Value)^(1/n) - 1
```